**Symptom index: what a Claude API resume request left out**

Server tools are tools that Anthropic runs, such as web search, web fetch and code execution. A turn that uses them can span several requests, either because the API paused it (`stop_reason: "pause_turn"`) or because a client tool, one that your code runs, has to finish first (`stop_reason: "tool_use"`). Each symptom below points to something missing from the request that resumes the turn.

| Symptom | Missing item | Fix |
|---|---|---|
| 400 whose message ends ``but no `web_fetch` tool was provided`` | The waiting server tool, in a turn that mixed server and client calls | Resend the original `tools` array |
| Validation error after `pause_turn` | The tool named by a final `server_tool_use` block that had not run yet | Include the same tools in the continuation |
| Earlier work gone, or a 400, after several pauses | One of the earlier paused responses | Keep all paused responses in `messages`, in order |
| Files written earlier in the turn no longer exist | The ID of the response's `container` | Send that ID with the continuation |
| 400 on a continuation that enables Resumable Messages (beta) | The resumption token | Continue with the token of the paused response |

Two of these rows describe losses that may not surface as errors. A continuation response carries new content only and never repeats what earlier paused responses held, so replacing the stored response instead of appending to the history discards that work. With the code execution tool, a continuation that omits the container ID runs in a new container, and the files from earlier in the turn are lost.

The last row applies only to requests that enable Resumable Messages, which are in beta. For those requests, the resumption token is how a `pause_turn` response is continued.